**Regime test: what a failed top row means**

The regime test comes built into the entry of the Claude model × effort staircase walk, which starts on the highest cost-plausible new-generation tier. If every cell in that top row misses the pre-registered quality floor, the eval sits at or above the models' capability frontier. In that case upgrading is a matter of quality and not of cost. The right response is to stop looking for savings and to report that finding plainly.